**Building a usage dashboard. Where in a Claude API response do I see code execution activity?**

Read `usage.server_tool_use.code_execution_requests`. The response's `usage` object holds the token counts, and the `server_tool_use` object nested inside it tracks use of the code execution tool:

```json
{
  "usage": {
    "input_tokens": 105,
    "output_tokens": 239,
    "server_tool_use": {
      "code_execution_requests": 1
    }
  }
}
```

This JSON example reports 105 input tokens, 239 output tokens and one code execution request. Note the nesting when you parse it: `code_execution_requests` is inside `server_tool_use`, one level below `input_tokens` and `output_tokens`. Your dashboard can log all three values from the same response.